**Design note: a thread map for multiagent sessions in Claude Managed Agents**

The goal is a dashboard that draws one lane per thread in a Claude Managed Agents session and shows how the threads talk to each other. The session's events supply what the map needs.

**Creating lanes.** `session.thread_created` opens a lane, and it has three possible origins. A multiagent session may have spawned a subagent thread, an advisor consultation may have started, or a workflow run may have created the thread. The thread name `anthropic.advisor` identifies a consultation. The field `workflow_run_id` holds the run's id when a workflow run made the thread and is `null` for any other thread, so it works as a grouping key.

**Drawing arrows.** Messages that cross threads in multiagent sessions appear as a pair of types. `agent.thread_message_sent` names its destination in `to_session_thread_id`. `agent.thread_message_received` names its origin in `from_session_thread_id`.

**Showing workflow runs.** A run's header follows `workflow_run.created`, `workflow_run.status_running`, `workflow_run.status_idle` and `workflow_run.status_ended`, the last of which includes `result`. Phase markers come from `workflow_run.phase_started` and `workflow_run.phase_ended`. The error banner listens for `workflow_run.error`, which has two uses: the server reports an error of a run, or it reports a start that it refused.

**Annotating activity.** `span.model_request_start` and `span.model_request_end` bound model inference, so they can shade the periods when the model was working. A small marker on `agent.thread_context_compacted` records each time the conversation context was compacted.